**Forking a conversation or starting fresh**

A product that lets users fork a chat with Claude Opus 5.5 can retain the earlier reasoning by resending everything up to the fork point exactly as it was. For anything else, such as a fresh conversation that continues the same work, the starting point is a summary, because thinking blocks do not transfer. This limit follows from preserved thinking, the Claude API check that requires replayed thinking to match the conversation in which it was written, and it applies to every model with that check.